Kustomize falls under `kubectl apply` for the purpose of checking a Claude Enterprise MCP tunnel, and both share a rule with Argo CD. Wherever your tool has no instructions of its own, follow the Helm instructions, unless a step says otherwise. Research preview tunnels need release 3.0.0 or later. An install named `mcp-tunnel` therefore starts its connection check with the Helm command:

```bash
kubectl -n mcp-tunnel get pods -l app.kubernetes.io/component=gateway
```